**I already have a reviewer subagent I like. If I set up an agent team in Claude Code, do I need to describe that role again from scratch?**

No, a subagent definition can be reused for a teammate, meaning a member of an agent team. When you ask Claude to spawn the teammate, name the subagent type that you want it based on. For a subagent named `code-reviewer`, you would ask Claude to spawn a teammate using the `code-reviewer` subagent type.

Don't assume the teammate becomes an exact copy. Claude Code applies parts of the definition to it, and the display mode determines which subagent scopes and which parts of the definition apply.